**Should my shared HTTP helper inject the Managed Agents beta header?**

*On another project I had a small wrapper that stamped a beta header on every request. I'm now writing Rust against Claude Managed Agents with the `anthropic` crate and was about to build the same thing for environments and vaults.*

You can skip the wrapper. In the Rust `anthropic` crate, each Managed Agents method lives under `client.beta()`, and those methods attach the beta header they need without any help from your code. Environments are reached through `client.beta().environments()`, agents through `client.beta().agents()`, and vaults through `client.beta().vaults()`:

```rust
let environment_id = client.beta().environments().create(params).await?.id;
```

Nothing in that line sets a header, and nothing has to. Starting the call from `client.beta()` is the only step on your side.